Two people are the smallest group that can subscribe, and 150 seats are the most an organization can hold: those are the size limits of the Claude Team plan. A single person doesn't meet the minimum. At the other end, a company on Team that has filled all 150 seats and needs further ones has a path forward, which is upgrading to the Claude Enterprise plan.